A device administrator at a shoe retailer pushed one settings file to every laptop in London, Frankfurt and Sydney. Now all three offices send their AI requests to the same regional address, though he meant each office to use its own.

The retailer runs Claude Desktop on third-party (3P), which routes inference through a provider the organization configures, and delivers the settings through MDM (managed device configuration such as Jamf or Intune). On Google Cloud's Agent Platform or Amazon Bedrock, the approach for a multi-region organization is to deploy distinct MDM configuration profiles per geography. Each group of users then sends inference requests to an endpoint in its own region.

Both providers offer Claude models in the EU, UK, and Asia/Pacific regions. Before writing the three profiles, he consults his provider's model-availability documentation for the current list.